**Q: If I ask Claude Tag about a metric, do I get a wall of text back? And is it a one-time thing?**

You get a chart accompanied by a short answer, posted in the Slack thread. Whether it comes once or repeatedly depends on how you word the prompt.

This message returns one result:

```text
@Claude chart the volume of requests in this channel by week, and how long each waited for a first reply.
```

This one names a time, so the result comes back on a schedule:

```text
@Claude every morning at 8, post yesterday's key metrics as a chart with a two-line summary of anything unusual.
```

The first draws on channel history alone. Metrics stored in a data warehouse require a warehouse connection on the channel.